**Q: Egress proxy allowlists headers and body fields on Claude API requests. What must it permit for self-hosted Claude Managed Agents after an upgrade from 0.16.0?**

Two things: the `anthropic-beta` header and the `thinking.block_binding` field. If a proxy filters requests to the Claude API and doesn't let these through, model calls from the new release can fail. The requirement covers upgrades of self-hosted Claude Managed Agents from 0.16.0 or earlier.

There is a fallback when you can't get those entries allowed: turn off earlier thinking on your deployment. Separately, make sure that the proxy isn't adding `cache_control` to model calls, since that can also cause failures on the new release.